**Q: What do the thread IDs look like in the Chat SDK × Claude Managed Agents quickstart, and what is the conversation part of them?**

In this quickstart (`managed-agents/chat-sdk` in the anthropics/claude-quickstarts repository), every browser conversation is a DM on a durable thread. The thread ID has three parts:

```
web:{userId}:{conversationId}
```

The `conversationId` portion is a Managed Agents session ID, copied verbatim. A session is the persistent server-side unit in Claude Managed Agents that runs the research for one conversation, and the Chat SDK is Vercel's chat layer, used here through its web adapter. Because the thread ID literally contains the session ID, every message sent in that browser conversation lands in that one session.